A student named Kofi is prototyping an agent that reacts to new chat messages. He gives the MCP server a callback address starting with `http://`, since his test host has no certificate, and the server refuses it immediately.

The server is following the TLS requirement of the MCP Events extension (SEP-3415, created 2026-10-05, status Final). In webhook delivery mode, a client calls `events/subscribe` with a callback URL in `delivery.url`, and the server POSTs signed events there. Callback URLs MUST use `https://`, and servers MUST reject a subscribe request whose `delivery.url` is not `https`, answering with `InvalidParams`.

The stated reason is that event payloads, and the `delivery.secret` sent in the subscribe request, would otherwise travel in cleartext. Kofi fixes the error by serving his receiver over TLS and subscribing again with an `https://` URL.